**Can you walk me through creating a new Claude Code cloud environment at claude.ai/code, and changing one later?**

Start on the new-session screen and open the environment selector, the first control in the row under the message box.

To add an environment, select **New environment**, fill in the form in the dialog that opens, and select **Add environment**. Your new session then uses the environment you just added.

To edit one, hover over its row and select the settings icon that appears on the right. After your last change, select **Save changes**.

When you're adding an environment or editing one of your own, the dialog has **Network access**, **Setup script**, and **Environment variables** rows, and selecting a row opens that setting.